**The first line of a prompt to Claude**

The first line of a prompt is the part that the Claude Academy course "Claude with Amazon Bedrock" ranks above all others in a request to Claude. It sets the stage for whatever text comes after it. The course teaches that getting this opening line right can dramatically improve the results, and it recommends two principles for writing it: clarity and directness.